Forty stadium seating maps are being checked by scripts in a ticketing company's agent when spending hits the ceiling. Some scripts are on hold because the agent has lots of unread output, and one call awaits the developer's approval.

These rules apply at a session budget cap in Claude Managed Agents with async tools (beta, header `managed-agents-2026-04-01`). A script's first new call returns an error. If it makes another call after that, the server ends the script once its open calls have results. Scripts paused for unread output are ended once none of that thread's calls runs or waits on the developer.

Order matters if she wants to keep such scripts. She must raise or remove the budget before any open call on that thread gets a result. For the call awaiting approval, that means changing the budget first and answering second.